`metrics.json`, the executor agent's output in Anthropic's skill-creator plugin, records more than tool call counts. `total_steps` is the number of major execution steps, `files_created` lists the output files created, and `errors_encountered` is the number of errors during execution. `output_chars` is the total character count of output files, and `transcript_chars` is the character count of the transcript. The schema's example values are:

```json
"total_steps": 6,
"files_created": ["filled_form.pdf", "field_values.json"],
"errors_encountered": 0,
"output_chars": 12450,
"transcript_chars": 3200
```